A backend developer counts dozens of on/off switches in her code for features that every user already has, and nobody has time to delete them. Commure handles these feature flags with a Claude skill, according to its CEO and founder Tanay Tandon in "The Claude Code guide for startups" (August 20, 2026). One of Commure's engineers invokes the skill with an instruction along these lines:

```
for every feature flag already released to everyone, open a PR removing it and the associated code
```

The engineer then reviews the pull requests (PRs) that come back. Tandon said such teardown previously lost out in prioritization because it is tedious and ships no features. He added that migrations which used to eat a lot of dev cycles are now "a plan and a fan out, done in a couple of hours."